A translation bureau runs long subtitle jobs on Claude Managed Agents. A timer on its server checks each job every minute, and the machine that hosts the agent's sandbox stays busy waiting even overnight.

Webhooks replace the timer. With Claude Managed Agents webhooks, the developer registers an endpoint, a URL on the bureau's server that receives notifications. The handler performs HMAC signature verification, a keyed-hash check on each incoming delivery. Webhooks cover a set of supported event types, so the developer confirms that the events she needs are among them, and she writes the handler around the defined delivery semantics. Because the bureau hosts the sandbox itself, a second option applies: self-hosted sandboxes support webhook-driven wake, which addresses the overnight waiting.